A runbook for a customs-paperwork assistant on Amazon Bedrock gives both of its AWS accounts identical steps for no-retention handling. Then the Anthropic account team reports that the first account already has zero data retention (ZDR) and the second does not. The second is linked in the Verification Portal.

End-customer ZDR setup on Amazon Bedrock depends on each account's state, so the runbook needs two branches.

**The account with ZDR** needs no opt-in. The team checks which end customers are eligible, moves all other traffic to an account without ZDR, and then continues at the step **Check the models and set the retention mode**.

**Any other account** being set up begins at the step **Request access in AWS**. An existing link in the Verification Portal doesn't let the second account skip that step.

ZDR on Amazon Bedrock applies to a whole AWS account, so non-eligible end customers need an account that stays without it.